**Deleting one Slack channel's Claude Tag data**

To erase what Claude Tag holds for a single channel, namely its sessions, memory, routines and published artifacts, an admin opens the channel's page and its **⋯** menu. Deletion alone can leave Claude replying through access inherited from the workspace. That happens if the workspace's own setting is on, or if the workspace has none and the setting on the **Slack** page is on. Running `/remove @Claude` beforehand prevents those replies. The menu item that performs the deletion, when the menu lists it, is **Remove this scope**.